For a few days in early May 2026, engineers at Ren's company saw their internal gateway's models listed when choosing a model in Claude Code. Then an update landed, the entries vanished, and Ren's platform team got the tickets.

The gateway was fine; the default had changed. In versions 2.1.126–2.1.128, the `/model` picker automatically listed models from the gateway's `/v1/models` endpoint when `ANTHROPIC_BASE_URL` pointed at an Anthropic-compatible gateway. Claude Code 2.1.129 (May 6, 2026) made this discovery opt-in through an environment variable:

```bash
export CLAUDE_CODE_ENABLE_GATEWAY_MODEL_DISCOVERY=1
```

Ren adds that line to the shell setup that already defines `ANTHROPIC_BASE_URL` for the engineers. With the variable set to `1`, Claude Code uses `/v1/models` discovery for the `/model` picker again.